# Comparing the analysis populations in the clinical-trial-protocol skill

Anthropic's clinical-trial-protocol skill, published in the anthropics/life-sciences repository, has Claude define each analysis population in Section 9.3 of the protocol it drafts. The populations differ in who is counted and in the question they serve.

| Population | Who is included | Who is left out | Use |
|---|---|---|---|
| Intent-to-Treat (ITT) | All randomized participants | No one | Primary efficacy |
| Modified Intent-to-Treat (mITT), if applicable | Randomized participants with ≥1 dose | Randomized but never dosed | Supportive efficacy, or primary if specified |
| Per-Protocol (PP) | Participants who completed the study per protocol | Those with major protocol deviations | Supportive efficacy |
| Safety | Everyone with at least one dose or partial dose | Randomized but never dosed | Primary for all safety analyses |
| Evaluable, if applicable | Those with valid baseline and post-baseline measurements for a given endpoint | Not specified | Sensitivity analysis for that endpoint |

ITT and Safety group participants by opposite rules. ITT analyzes people under the arm they were randomized to, whatever treatment they actually received, and the skill calls this a conservative approach that preserves randomization. The Safety population is analyzed as-treated, under the treatment each person really received.

When mITT is made the primary efficacy population, the protocol has to justify it. The skill's example rationale is "Participants never dosed have no opportunity to benefit".

To belong to PP, a participant must have received at least a set share of planned doses (the example given is ≥80%), completed all required efficacy assessments, and had no major protocol deviation affecting efficacy. The protocol should also say what counts as major. PP gives an estimate of the treatment effect under ideal adherence.